**Q: I found the hosting folder in Anthropic's claude-cookbooks repo. Does it build a different agent for each cloud, or what is it for?**

It deploys a single agent in three ways. The `claude_agent_sdk/hosting/` directory in claude-cookbooks takes the research agent from the notebook `00_The_one_liner_research_agent.ipynb` and runs it through three tiers: local Docker, Modal and Kubernetes. Modal is Tier 2. Across all three, the agent, the container image and the HTTP interface stay the same, and only the operational machinery around the container changes. A client written against the agent on local Docker therefore talks to the same HTTP interface when the agent moves to Modal or Kubernetes.